Chemists at a lab automation company want each instrument command exposed as its own tool, about 12,000 in total. In a smaller pilot, they also noticed that a lookup for centrifuge tools brought back five of the nine that exist.

Both points trace to count limits of the tool search tool, the Claude Platform feature that lets Claude search a catalog and load definitions on demand. Tools held back until discovery carry `defer_loading: true`, and one request can include at most 10,000 of them. The 12,000-command catalog has to shrink, or be divided across requests, to stay within that ceiling.

The five results are the default: each search returns up to 5 matching tools. Claude can change this by setting `limit` in its search input to any integer from 1 to 10,000, so a search with a `limit` of 9 or more has room for the whole centrifuge group.